**I'm new to the Claude Agent SDK in TypeScript. I've created a session store and called `query()`, but how do I print just Claude's final answer?**

Loop over the messages that `query()` yields with `for await`, and pick out the one whose `type` is `'result'` and whose `subtype` is `'success'`. Its `result` field holds the answer. The reference S3, Redis and Postgres session-store examples all use this same pattern, where `store` is the `SessionStore` adapter you built to hold transcripts:

```typescript
import { query } from '@anthropic-ai/claude-agent-sdk'

for await (const message of query({
  prompt: 'Hello!',
  options: { sessionStore: store },
})) {
  if (message.type === 'result' && message.subtype === 'success') {
    console.log(message.result)
  }
}
```

Those adapters are reference code that you copy into your project; only `query` comes from the published package here.